**Where the words are: fragment path and final path in Python**

Text from a subagent reaches a Python reader twice when previews are enabled on its Claude Managed Agents (beta) thread stream. It comes first in pieces, which can be written to the console with no newline between them. It comes again as a full list of content blocks, and this version is the one to trust. The pieces live at `event.delta.content.text` on `event_delta` events, and the blocks live in `event.content` on the buffered `agent.message`.

```python
if event.type == "event_delta":
    print(event.delta.content.text, end="")
elif event.type == "agent.message":
    for block in event.content:
        if block.type == "text":
            print(block.text, end="")
```